A 100% pass rate on model validation tests was achieved by 5,434 lines of verified Go code at the cloud security company Wiz, according to Anthropic's customer story. Engineer Liron Levin produced the code in two days with Claude Code, which generated Go assembly along the way. It was a conversion of 20,000 lines of C++ used for data classification, from the library called fastText.